# Glossary: Terms Used in Claude OpenTelemetry Tracing

**OpenTelemetry (OTel).** A vendor-neutral standard supported by most observability platforms. Claude Platform uses it for tracing, so a team can view Claude traces in the platform it already operates.

**Trace.** The complete record of a single request passing through a system.

**Span.** One step within a trace. A model request is a span, and so is a tool use.

**GenAI semantic conventions.** The set of conventions from which the Claude API and the Anthropic SDK take their span attributes. An observability platform that supports these conventions can recognize Claude's spans without additional setup.

**SDK tracing.** Tracing produced by the Anthropic SDK. It is configured in application code: install the SDK, then register a tracer provider.

**API tracing.** Tracing produced by the Claude API itself. It is configured by adding a destination, either in the Claude Console or with the Admin API, and it requires the Admin permission. Its supported platforms are the Claude API, Claude Platform on AWS, and Claude Models on Google Cloud (Anthropic managed).

**Both together.** The arrangement in which SDK tracing and API tracing are each set up. It is optional, since either kind works alone. Its effect is that one trace holds a request's SDK spans and its API spans.

**Claude Code monitoring, Agent SDK observability, Cowork activity monitoring.** The separate topics that cover monitoring for Claude Code, the Agent SDK, and Cowork, in that order. They are documented apart from OpenTelemetry tracing for the Claude API and the Anthropic SDK.